**What's the "System tasks" row in `/tasks`?**

It groups the background work that Claude Code runs for itself. Claude Code 2.1.285 changed the `/tasks` command to fold all of that work under one row labeled "System tasks". The tasks are still viewable: select the row and press Enter, and `/tasks` shows them. If you upgraded to 2.1.285 or later and Claude Code's own background tasks seem to have disappeared from the list, look under that row, since the change folded them together there.